When data violate the assumptions behind a planned analysis, the fallback is a transformation or a nonparametric test. Three assumptions are examined, each with its own tool: Schoenfeld residuals for proportional hazards, Levene's test for homogeneity of variance, and the Shapiro-Wilk test together with Q-Q plots for normality. This is the approach prescribed for the statistical plan of protocols drafted with Anthropic's clinical-trial-protocol skill from the anthropics/life-sciences repository.